**A different team owns our Microsoft Foundry resource, and my team created the Claude user profiles. Will their deployment accept our IDs?**

That depends on a link between the two organizations. User profiles are Claude Platform's records for individual end customers, each with a `uprof_` ID that you send on that customer's requests. A Microsoft Foundry deployment hosted on Anthropic checks the ID on every request.

For the check to pass, the organization that holds the Foundry resource must be linked to the organization that created the user profile. If the link is missing, the check can fail with a `400` error of type `invalid_request_error`, even for a well-formed ID. Confirm that the link exists before routing customer traffic through the deployment. A malformed ID returns the same error type.